**Which Anthropic Ruby SDK release first supported a given model**

A Ruby project that wants a release of Anthropic's SDK listing its Claude model can check three dates. The release of 2026-09-28, numbered 1.74.0, brought in `claude-sonnet-5-5`. The one from 2026-09-22, numbered 1.73.0, introduced support for `claude-opus-5-5`. Going back to 2026-09-01, release 1.68.0 covered two models at once, namely `claude-fable-5-1` and `claude-mythos-5-1`.